**An external key that changes during validation**

If an external key changes while a request is in the middle of validating it, the Claude API answers that request with HTTP status 409. The remedy is to send the same request again. Within the External Keys endpoints under `/v1/organizations/external_keys`, the error code for this situation is `external_key_changed`.